A nightly job at an online bookshop asks an agent to clean up catalog entries. Some mornings the log says "finished" with no error, yet the output stops halfway. The script treats the end of its `for await` loop as the end of the work.

With Claude Managed Agents, that assumption is unsafe. A session's event stream can fail, and it can also end with no error before the turn is over. A client has to reconnect until it reads the status event that ends the turn. In the TypeScript SDK, the developer records whether such a status was seen, and calls `client.beta.sessions.events.stream(session.id)` again whenever the stream throws or ends without one. The ending statuses are `session.status_terminated`, or `session.status_idle` with an `event.stop_reason.type` other than `"requires_action"`. An idle event with `requires_action` means the session is waiting on the client.